An organization prompt and a workspace prompt greet you the first time you sign in from the terminal to use Claude Managed Agents (beta) on the Claude API. The organization choice appears only for members of several organizations, and the workspace choice follows it. Signing in opens the browser, and it presumes a Claude Console account (https://platform.claude.com/) and an installed `ant` CLI. The command that begins it is:

```bash
ant auth login
```